# Worked example: a device-code sign-in to a Claude Desktop bootstrap server

This trace follows Claude Desktop as it signs in to a bootstrap server, the endpoint that returns a user's configuration, when that server is also the authorization server. Here `bootstrapUrl` is `https://config.example.corp/user/bootstrap`.

**Discovery.** A trailing `/bootstrap` or `/user/bootstrap` is stripped to form the issuer base, so the RFC 8414 metadata is served at `GET https://config.example.corp/.well-known/oauth-authorization-server`:

```json
{
  "issuer": "https://config.example.corp",
  "token_endpoint": "https://config.example.corp/oauth/token",
  "device_authorization_endpoint": "https://config.example.corp/oauth/device"
}
```

All endpoint URLs stay on the `bootstrapUrl` origin, since the app rejects metadata that points elsewhere.

**Device authorization.** A `POST` to `device_authorization_endpoint` returns:

```json
{
  "device_code": "EXAMPLE-DEVICE-CODE-OPAQUE-TO-CLIENT",
  "user_code": "ABCD-EFGH",
  "verification_uri": "https://config.example.corp/activate",
  "verification_uri_complete": "https://config.example.corp/activate?user_code=ABCD-EFGH",
  "interval": 5,
  "expires_in": 600
}
```

The app opens the verification URL in the user's browser and displays `ABCD-EFGH`. Both verification URIs must be on the `bootstrapUrl` origin too, so an upstream identity provider is federated behind the server's own pages instead of being returned directly.

**Polling.** The app calls `token_endpoint` repeatedly with the `device_code` and `grant_type=urn:ietf:params:oauth:grant-type:device_code`. Until the user approves, the server answers `{"error":"authorization_pending"}`. After approval it returns:

```json
{ "access_token": "eyJhbGciOiJSUzI1NiIs...", "expires_in": 3600 }
```

An `interval` of 5 falls inside the range of 1 to 30 seconds that the app allows for polling. The grant times out after 5 minutes. The 3600-second token lifetime also fits, because the app limits the returned lifetime to between 5 minutes and 30 days.

**Configuration.** On `GET https://config.example.corp/user/bootstrap` with a valid bearer, the server identifies the user from the token claims and returns that user's configuration.